`app.entrypoint` is a Claude Code OpenTelemetry attribute used to compare usage across surfaces, added to metrics and events when `OTEL_METRICS_INCLUDE_ENTRYPOINT=true` is set. The value `cli` stands for interactive CLI sessions. The Claude Desktop Code tab is spread over three values, `claude-desktop`, `claude-desktop-3p` and `remote_desktop`, so a query for that tab should group all three together.